While handing a project to a colleague, Sofia tells Claude Code to upload a few files to the team's connected storage app. The README and the build script go through, but Claude Code refuses the `.env` file.

This refusal is a check built into file transfers with connectors, the beta feature that lets Claude send files to apps from the connectors directory. Before sending, Claude Code looks at files named like credentials, such as `.env` or `.pem`, and refuses most of them.

There is one exception: files you attached yourself. If Sofia does intend to pass that `.env` along, she attaches it herself rather than naming it for Claude Code to pick up, and then says where it goes. If it was included by accident, she can drop it from the request.